Counsel for a video-hosting site receives an angry letter about a user's upload and wants to see which arguments and hurdles might stand in the claimant's way. A memo from the infringement-triage skill, part of the ip-legal plugin in Anthropic's claude-for-legal repository, collects these under the heading "Defenses and thresholds."

The items flagged there depend on the mode, meaning whether the right at issue is trademark, copyright, patent or trade secret. The template lists the dilution fame threshold, the registration prerequisite, the § 512 safe harbor, invalidity, inequitable conduct, preemption, reverse engineering, consent, license, laches and the statute of limitations, with the instruction "Flag each." In a copyright run of `/ip-legal:infringement-triage`, registration and the DMCA safe harbor (if applicable) are among the factors walked. Each appears as a flag for attorney judgment and is not resolved by the memo.